The Postman connector for Claude provides five tools for Postman environments: `createEnvironment`, `updateEnvironment`, `deleteEnvironment`, `getEnvironment` and `getAllEnvironments`. The names cover creating, updating, deleting and getting an environment, plus getting all environments. Environments are also one of the areas that the connector's Claude marketplace listing names when it says Postman's MCP server lets users prompt AI to automate work.